Protecting what goes into an AI model is a separate job from checking what comes out, and MVB Bank does both. On the output side it has human review and confidence thresholds. On the input side, information is made anonymous before the model ever receives it, according to Joel Hawks, SVP of AI, Automation, and Data at MVB Bank, who gives the protection of customers' data as the reason.